If an MCP (Model Context Protocol) server echoed back the body, headers or status line that a webhook endpoint returned, a subscriber could use those details to probe internal services. For that reason SEP-3415, the Events extension (created 2026-10-05), lets a failed delivery be described only by a fixed category string, with no raw endpoint output. A client looking into failing webhook deliveries finds that category in `deliveryStatus.lastError`.